A weather service turns forecast data into one-sentence alerts for commuters. The developer feels that the chosen Claude model reasons far more than such a small job needs, and the Claude API has already refused the request to turn thinking off, because this model always thinks.

For an always-thinking model, such as Claude Sonnet 5.6, the amount of thinking is reduced through effort. The request omits the `thinking` parameter entirely and lowers `output_config.effort`:

```json
{
  "output_config": {"effort": "low"}
}
```

Lower effort minimizes thinking without removing it. Should the alerts need thinking fully off, the service has to switch to a model that can turn off thinking. Claude Haiku 5.5 and Claude Opus 5 do so with `disabled`, and Claude Sonnet 5.5 with `between_tools`, each at `high` effort or lower.